A weather-data company wants a remote server to write daily forecast summaries with Claude. The engineer reaches that server only through a terminal session, and it has no browser. On her laptop she signed in to the `ant` CLI, Anthropic's command-line tool for the Claude API, with `ant auth login`, which opens a browser-based OAuth flow against the Claude Console.

The missing browser does not rule out `ant`. The CLI supports signing in on a host without a browser, and it offers other ways to authenticate. Those options include:

- Workload Identity Federation
- an API key
- Google Cloud credentials, for Claude Models on Google Cloud (Anthropic managed)

She can therefore use the browserless sign-in or choose one of these methods for the server. The Google Cloud credentials option applies to Claude Models on Google Cloud (Anthropic managed).